`read:compliance_user_data` and `read:compliance_org_data`, when both are on one Enterprise Admin API key, let that key read who made a Security posture attestation. The audit scope `read:org_audit` unlocks the same detail by itself. Under either arrangement, the key sees the attestation's author only where the endpoint returns that information for the organization in question.